A property management firm runs a nightly job that rewrites each Slack channel's Claude settings from a master list. The list asks Claude to keep reading all maintenance channels without pause. Some channels return `400`, while an older channel that already had the behavior accepts the same request.

The setting involved is `reply_mode` in the Claude Tag API, a beta for Claude Enterprise organizations only. Two of its modes aren't available everywhere: `always_awake`, where Claude doesn't stop reading the channel on its own, and `thread`, where Claude starts a thread session under new top-level messages from workspace members.

Sending either one to a channel where it isn't available returns `400`, unless the channel already stores that mode. So resending `{"type": "always_awake"}` to a channel that holds it isn't refused on those grounds, and a success there proves nothing about other channels. The job should handle refusals per channel.